**Briefing: investment and net worth data through the Copilot Money connector**

Copilot Money, a personal finance app, offers a connector that lets Claude read a subscriber's data. The company says the connector makes it seamless for people to view their financial data, and ties this to its stated belief that people should be able to see that data wherever they choose.

Investments account for the largest group of tools, nine in all:

```
get-investment-holdings
get-investment-aggregated-holdings
get-investment-allocation
get-investment-balance-history
get-investment-performance
get-investment-benchmarks
get-investment-benchmark-performance
get-investment-holding-price-history
get-investment-top-movers
```

A second group covers the wider balance sheet, with six tools for accounts, income, goals and net worth:

```
get-accounts
get-account-balance-history
get-account-performance
get-monthly-income
get-goals
get-networth-history
```

The two lists overlap in shape. Balance history appears in both, as `get-account-balance-history` and `get-investment-balance-history`, and so does performance, as `get-account-performance` and `get-investment-performance`.

On access, the connector signs users in with OAuth. According to Copilot Money, this is the secure login standard that its data aggregators also rely on, so a user's Copilot credentials are never handed to the AI tool. The company also advises users to go through the AI tool's privacy policy before they connect, in order to learn how their data may be used.